Everything between the tags belongs in a scan or review of a Claude Tag or new projects experience transcript from the Compliance API for Claude Enterprise, since a person may have typed both the tags and the words. An empty pair is equally inconclusive: Anthropic-added text can be left out partly or fully with no field recording it, but emptiness does not prove that this happened. The tags concerned are `<system-note>` and `<session-context>`, and an empty pair looks like `<system-note></system-note>`.